**Q: What did Intercom measure?**

According to Anthropic's article "The path to an AI-native SDLC" (December 17, 2026), Intercom's speed metric was averaged pull requests (PRs) merged for everyone in R&D. Its quality metric was downtime from breaking code changes. The authors mention Intercom while advising organizations to pick one number for speed and one for quality. They describe Intercom's metrics as slightly different from those of the Claude Code team, whose target was for most PRs to merge with at most one person involved, including the author, without an increase in reverts or incidents.